An in-house attorney learns that her company has added offices and staff in states other than the one where it was formed. She wants to see where the business operates without being registered there.

The entity-compliance skill in the corporate-legal plugin of Anthropic's claude-for-legal repository addresses this under foreign qualification gaps. Running `/corporate-legal:entity-compliance --audit` draws on the entity table in the plugin's practice profile, `CLAUDE.md`, and lists states in the company's operational footprint (offices, employees) that the tracker does not show as qualified.

The list is a question for her to answer. Claude can flag the question but cannot determine presence independently, so the attorney must confirm operational presence in each listed state. The skill also does not determine whether foreign qualification is required in a given state, because that analysis depends on facts about business activity that the attorney must confirm.